**Reading history files is allowed in auto mode, writing to them is not**

Claude may read the `.jsonl` files in `~/.claude/projects/`, or in a config directory you configured instead, during a Claude Code auto mode session. A write to one of them is stopped by default, and routing the write through a shell command makes no difference. The metadata lines appended to each entry for Claude Code's own checks are covered too. These files are session transcripts, and the model enforcing the rule is the auto mode classifier, which reviews actions so you aren't prompted.